Devi builds a dashboard for a regional airport that uses Claude to label travelers' tweets as positive or negative. She planned to keep a list of words like "Excellent" and flip the label by hand whenever they appeared next to "delay". The list would never cover every sarcastic phrasing.

The prompt itself is the better place to handle a corner case like this. The pattern has two parts: a line of context that highlights what Claude should watch for, then an example, meaning a sample input paired with its ideal output in XML tags.

```
Be especially careful with tweets that contain sarcasm.
For example:
<sample_input>
Oh yeah, I really needed a flight delay tonight! Excellent!
</sample_input>
<ideal_output>
Negative
</ideal_output>
```

The first line names the hazard, and the pair demonstrates the correct label. For tricky scenarios like this, Devi can supply several pairs, which is called multi-shot prompting.